A data engineer named Wen distributes her MCP server as a PyPI package. Every walkthrough she finds for listing a server uses TypeScript and npm, and she wonders whether she needs a completely different procedure or a rewrite.

She needs neither. The MCP Registry, which is in preview, accepts non-npm packages: PyPI, NuGet, OCI and MCPB. The overall publishing flow for them is identical to the npm flow, using the same `mcp-publisher` CLI tool. The one part that changes is ownership verification, the step that lets the MCP Registry check that a package matches its metadata. For npm, that step is an `mcpName` property in `package.json`; the mechanism is different per package type. Wen applies the verification mechanism for PyPI and then follows the remaining steps unchanged.